**How do I make Claude on Bedrock say where in my PDF it found something? Big rewrite?**

No rewrite is needed on the request side. When you use Claude with Amazon Bedrock, enabling citations for a PDF takes a single extra parameter, `"citations": {"enabled": True}`, placed in the document dictionary. In Python, where `file_bytes` holds the PDF's raw bytes, the document part looks like this:

```python
{
    "document": {
        "format": "pdf",
        "name": "earth",
        "source": {"bytes": file_bytes},
        "citations": {"enabled": True}
    }
}
```

That setting tells Claude to track where it finds information and to include citation data in its response. Expect the response to look different afterward: it arrives as text parts plus citations content parts, which are structured data mapping statements back to locations in the document.